**Skimming the Code with Claude listings, I noticed a session called "The Capability Curve." Am I right that it's about how quickly AI models are improving and what that means for people who build on Claude?**

Yes. "The Capability Curve" was a session listed for Code with Claude, an Anthropic event, and its description opened with the claim that "Frontier models are getting more capable, fast." Frontier models are the most advanced AI models, and the curve in the title refers to the growth in what they can do. According to the description, the session covers two questions: where that curve is going, and what it means for developers building on Claude.